Priya builds a customer support tool on Claude Managed Agents. When a ticket's details change partway through, her code starts a brand-new agent session and abandons the old one. She wants to edit the session that already exists.

The Claude API has a beta Managed Agents endpoint for this, called Update Session. It is a `POST` request to `/v1/sessions/{session_id}`, where the path parameter `session_id` is a string identifying the existing session to change. The changes go in the JSON body:

```bash
curl https://api.anthropic.com/v1/sessions/$SESSION_ID \
    -H 'Content-Type: application/json' \
    -H 'anthropic-version: 2026-10-21' \
    -H 'anthropic-beta: managed-agents-2026-04-01' \
    -H "Authorization: Bearer $ANTHROPIC_API_KEY" \
    -d '{
          "title": "Order #1234 inquiry"
        }'
```

Priya sets `$SESSION_ID` to an ID such as `sesn_011CZkZAtmR3yMPDzynEDxu7`. The API responds with the session object.